**Where a self-hosted Claude Managed Agents session keeps its files**

Self-hosted Claude Managed Agents is available on request. To get access, contact your Anthropic account team.

An agent does its work in a sandbox, and its files live in that sandbox's working directory. On Kubernetes and Docker Compose, the path is `/workspace`. No API serves this directory, so the method for moving files follows from whatever runs the sandboxes.

On those two platforms, storage belongs to the session and outlives any single sandbox. Every session gets a `/workspace` volume of its own. When the session goes idle, its sandbox stops. When work resumes, the next sandbox sees the files that the previous one left. A report written to `/workspace` in the first turn is therefore still there for a later turn, provided that the volume hasn't been removed in between.

Input and output on Kubernetes and Docker Compose take these routes:

- **In:** attach Git repositories to the session, or attach files with the Files API.
- **Out:** have the agent upload the files or run `git push`, or download the session's outputs with the Files API.

How long the volume lasts differs by platform. On Kubernetes, it remains until the session ends or until the session passes an idle limit that you configure.